Growth of exactly zero for every product, with a trend that looks flat regardless of real sales, is the symptom of comparing two quarters through a QuickBooks call that disregards dates. Both quarters return one and the same year-to-date number. For the same reason, a ranking headed "top and bottom performers this quarter" would really be a year-to-date list, with nothing to reveal it. Anthropic's Small Business plugin traces these effects, in `quickbooks-report-traps.md`, to `qbo_accounting_get_sales_by_product_summary`.